After a bad night with several late jobs, a general manager asks why the morning report does not simply rearrange the whole day's work into a better order.

The `daily-production-report` skill in Anthropic's Claude for Manufacturing plugin sets a hard scope line against that. Rescheduling is limited to one or two traced moves, never a re-optimised day. The line is described in `reference/reschedule-scope.md`, which Claude is told to read before proposing any move. The skill's reason is that "a plausible-looking schedule that quietly violates constraints is worse than no proposal at all."

What the manager gets instead is a specific reschedule or changeover move for a significant exception, with its consequences traced: what it displaces, what still misses its date, and what was checked versus not checked. It is drafted for the scheduler and never applied.